**Design note: running Claude content moderation in production**

This note covers a community site that screens user comments with the Claude API. Claude receives each comment with the site's unsafe categories and replies in JSON. The design has one routing decision and three operating practices.

**Routing.** The prompt asks Claude for a risk level from 0 (no risk) to 3 (high risk) rather than a yes-or-no verdict. The level feeds the larger system, which can filter content on its own or queue a comment for human review. One possible policy blocks high-risk messages automatically and flags users with many medium-risk messages for a person to examine.

**Feedback to users.** Whenever input is blocked or a response is flagged, the user should learn why and how to reword the message appropriately. The feedback should be informative and constructive. In Anthropic's moderation examples, the `explanation` field of Claude's JSON reply provides it, so the site shows that field to the author.

**Analysis of flagged content.** The site keeps a record of which types of content are being flagged. Over time this record reveals trends and points to areas where the system could improve. The `categories` field, which lists the unsafe categories a comment violated, is a natural thing to tally.

**Ongoing evaluation.** Performance is reassessed on a regular basis using metrics such as precision and recall. The results drive iterative changes to three things: the moderation prompts, the keywords and the assessment criteria.